**I've been porting an app to the Zoom Video SDK for Web, and my understanding is that `attachVideo` hands me back an element that I have to put on the page myself. Have I got that right?**

Yes. In the Video SDK for Web guide of the partner-built Zoom plugin, found in Anthropic's knowledge-work-plugins repository, showing a participant's video takes two steps. You await `attachVideo` on the media stream, passing the participant's user ID and a quality value, and then you append the element it returns to a container in your page:

```javascript
const element = await stream.attachVideo(user.userId, VideoQuality.Video_360P);
container.appendChild(element);
```

The guide's example uses `VideoQuality.Video_360P` as the quality. The `stream` object comes from `client.getMediaStream()`, which is only available once the client has joined the session.